**A checklist for deciding whether to keep a copy**

*Storage isn't free. Which situations actually justify exporting Claude Compliance API data instead of querying it when needed?*

Start from direct API retrieval with no parallel copy, and export only where data has to outlive its retention or deletion. Six cases qualify:

1. Your legal-hold or audit horizon for activity metadata or local session transcripts exceeds 6 years.
2. Your content-retention policy is shorter than your eDiscovery horizon.
3. A finite custom conversation retention period ends before you can let certain local transcripts go.
4. Chat content or remote session transcripts must survive deletion, as under a legal hold.
5. Claude Tag session transcripts must be kept.
6. A workflow might hard-delete content through the API.

If none applies, query on demand.